**The `clinical-trial-protocol` skill**

`clinical-trial-protocol` is the skill in Anthropic's Claude for Healthcare plugin whose audience is pharma. The plugin's README describes what it does as "Generate FDA/NIH-compliant clinical trial protocols for devices or drugs," so the compliance description is the README's own claim. Both devices and drugs fall within its scope. The skill is part of a plugin that is marked experimental and under active development.